Devon is building a shopping assistant in which one coordinating agent launches three helper agents to research camping gear over the Model Context Protocol (MCP). All three should fill a single order while browsing different stores in parallel. His first setup had the helpers overwriting each other's browser state, and his second left him with three separate carts.

SEP-2567 (Final, created 2026-03-11) uses this orchestrator-and-subagent case to show why MCP session scoping falls short:

| Session model | Cart (want shared) | Browser (want isolated) |
| - | - | - |
| Subagents share the parent's session | shared | shared, so it gets clobbered |
| Subagents get their own sessions | isolated | isolated |

No session boundary meets both needs, so rearranging sessions cannot fix Devon's problem. The proposal replaces session state with explicit state handles: server-issued IDs, such as a `basket_id` for the cart and a `browser_id` for each browser, passed as tool arguments.